**`load_tokens()` and `save_tokens()` raise `NotImplementedError` as shipped**

`load_tokens()` and `save_tokens()` are stubs in Anthropic's Python refresh sample for Linked billing (Claude Platform OAuth, beta), and they fail until you connect them to your secret store. The sample's `threading.Lock` per connection ID covers one process, so several replicas need a lock they all share. `ConnectionTokens`, the object the stubs read and write, declares both tokens with `field(repr=False)` so that its printed form omits them.

```python
def load_tokens(connection_id: str) -> ConnectionTokens:
    raise NotImplementedError("Read the tokens from your secret store.")

def save_tokens(connection_id: str, tokens: ConnectionTokens) -> None:
    raise NotImplementedError("Write the tokens to your secret store.")
```